**Pull request description: add a prompt builder for grouped moderation with Claude**

*Summary.* This change adds the prompt-building part of `batch_moderate_messages(messages, unsafe_categories)`, following Anthropic's Python example for the Claude API. The first argument holds the user texts to check, and the second holds the unsafe category names. Both feed a single `assessment_prompt`. One API call covers the entire batch, and the function returns Claude's assessment as parsed JSON.

*Input formatting.* XML-like tags mark where each input starts and stops:

```python
unsafe_category_str = "\n".join(unsafe_categories)
messages_str = "\n".join(
    [f"<message id={idx}>{msg}</message>" for idx, msg in enumerate(messages)]
)
```

Inside the prompt's f-string, those two strings land in their own blocks:

```text
Messages:
<messages>
{messages_str}
</messages>

Unsafe Categories:
<categories>
{unsafe_category_str}
</categories>
```

Each message becomes one `<message>` element with a numeric `id`, and newlines separate the elements. The `<categories>` block lists one category on each line.

*Closing instructions.* After the JSON format description, the prompt ends like this:

```text
Important Notes:
- Remember to analyze every message for a violation.
- Select any number of violations that reasonably apply.
- Do not include markdown formatting or code fences in your response.
```

Reviewers, please leave the first two bullets in place. One asks Claude to examine all messages in the group. The other leaves the count of violations open, limited only by what reasonably applies.

*Open question.* The change does not fix how many messages a caller should pass at once. Larger groups can bring the cost down, yet they might also reduce quality slightly. Finding the best size for our traffic might require experiments, so the caller decides the size for now.